The Regulatory Source Catalog is a reference file for the reg-feed-watcher skill in the regulatory-legal plugin, part of Anthropic's claude-for-legal repository on GitHub. Its table of US state regulators comes with a caveat: coverage is uneven. The catalog gives priority to states that actively enforce privacy or consumer protection law. It also notes that many state regulators publish only HTML pages, and for those without an RSS feed it offers two options: configure the regulator as "manual", or set up web-page change detection.